Every month, Olu posts a reminder in the engineering channel: use your company login for Claude Code, not your personal one. He manages developer laptops at a retailer whose Claude for Enterprise organization has the arrangement in which Anthropic does not store prompts and replies, and some people still miss the reminder.

Managed settings can enforce what the reminder only requests. The arrangement is Zero Data Retention (ZDR), and it applies to Claude Code requests that authenticate into a ZDR-enabled organization. Sessions under a personal account, or under an API key from a different organization, fall outside it.

Olu deploys two managed settings, `forceLoginMethod` and `forceLoginOrgUUID`. Together they require that developers' claude.ai logins in Claude Code belong to the ZDR organization. That requirement concerns claude.ai logins, so Olu should separately check how the two keys treat Claude Console logins.